**Porting the Acme Insurance Prompt for Claude to Your Own Business (Python)**

The car insurance example for Claude customer support keeps its prompt as constants in `config.py`. To reuse the pattern for another company, change the wording and keep the structure.

First comes the role. The example's system prompt is a constant called `IDENTITY`:

```python
IDENTITY = """You are Eva, a friendly and knowledgeable AI assistant for Acme Insurance
Company. Your role is to warmly welcome customers and provide information on
Acme's insurance offerings, which include car insurance and electric car
insurance. You can also help customers get quotes for their insurance needs."""
```

Replace the name, the company and the duties, and stop there. Only role prompting goes in the system prompt. Claude performs best when the bulk of the material, such as company background and product details, sits in the first `User` turn.

Next, write the block for greetings and general guidance. Acme's version holds four things inside `<static_context>` tags: an about blurb, a product list (car, electric car and two-wheeler insurance), business hours and a customer service number. A skeleton for your own content looks like this:

```python
STATIC_GREETINGS_AND_GENERAL = """
<static_context>
About: [your blurb]
Products: [your list]
Business hours: [your hours]
Customer service number: [your number]
</static_context>
"""
```

Repeat the step for each remaining task, one constant at a time. Separate parts make debugging easier, since you can adjust one quickly without reworking the whole prompt.

Finally, read the result with two questions in mind. Does Claude have enough direction and context to answer appropriately? Does it keep enough flexibility to handle the wide range of inquiries that customers bring? A support prompt has to satisfy both.